A private marketplace is the usual source of the Claude plugins that an organization distributes to its people, and the organization's admin manages it. A plugin is a group of files that teaches Claude a specific job. This route differs from the personal one, in which a user adds a plugin in Claude on the web or in Claude Desktop and it is saved to that user's own account.